# Code review: a shell export of per-user token usage

The script under review pulls the Claude API's legacy Get Per-User Token Usage report, which is available on a Claude Enterprise plan to a key with the `read:analytics` scope. It sends one request and saves the body.

```bash
curl -G https://api.anthropic.com/v1/organizations/analytics/user_usage_report \
    -H 'anthropic-version: 2026-10-21' \
    -H "Authorization: Bearer $ANTHROPIC_API_KEY" \
    -d 'starting_at=2026-09-01T00:00:00Z' > usage.json
```

**Approved.** This is the minimal form of the call. Using `-G` together with `-d` puts the single parameter, `starting_at`, in the query string of a GET request. Its value is an RFC 3339 timestamp with a timezone, as the endpoint expects. The `anthropic-version: 2026-10-21` header is optional and can stay.

**Change 1: read the whole envelope.** The downstream step looks only at `data`, the array of usage rows. A 200 body has four more top-level fields: `data_refreshed_at`, `has_more`, `next_page` and `organization_id`. Record `data_refreshed_at`, because data beyond that timestamp is incomplete.

**Change 2: follow the cursor.** One request can leave rows unfetched. Whenever `has_more` is true, repeat the call with identical parameters and add the `next_page` value as `page`:

```bash
curl -G https://api.anthropic.com/v1/organizations/analytics/user_usage_report \
    -H 'anthropic-version: 2026-10-21' \
    -H "Authorization: Bearer $ANTHROPIC_API_KEY" \
    -d 'starting_at=2026-09-01T00:00:00Z' \
    -d "page=$NEXT_PAGE"
```

**Change 3: handle HTTP 410.** That status means the cursor expired. The script has to restart pagination at page one, without the old cursor.